Why would the highest effort still produce follow-up steps with no reasoning? The developer of a telescope observation scheduler asks this after moving from `xhigh` to `max`. Claude reasons about the astronomer's request, calls a sky-position tool, and then handles the returned coordinates without a `thinking` block.

This pattern is expected on the Claude API. A request that only processes tool results can skip thinking at any effort level, and `xhigh` and `max` are no exception. In a tool loop, the first request after user input typically holds most of the reasoning.

Raising effort is therefore not a way to guarantee thinking after a result. The scheduler's code should accept responses with or without `thinking` blocks, and it can inspect each response for them when it needs to know whether Claude thought at that step.